**When should a photo archive agent be nudged?**

A museum's digitization team runs a Claude agent that tags scanned photographs, looks up catalog records and files each image through tool calls. Curators want occasional word on how far it has gotten. The developer tried a wall-clock timer, but one slow database lookup set it off moments after the agent had reported in.

Counting steps fits this case better than counting seconds. The application can detect a quiet agent by keeping a tally of the tool-calling steps in which the agent stays silent. That count then serves as the trigger for a reminder: the application sends a turn-scoped system message, meaning a system message scoped to a turn, that asks Claude for a progress update. Anthropic demonstrates both halves, the count and the message, in its thinking example titled "Reminding a quiet agent to send progress updates."